**Q: I set my Claude Code hook's matcher to "bash". That should catch the Bash tool, shouldn't it?**

No. Matchers are case sensitive, so `"bash"` won't match the Bash tool; write `"Bash"`. A matcher filters which tools trigger a hook, and for filtering tools it applies only to PreToolUse, PostToolUse and PermissionRequest hooks. The basic forms are:

- `"Write"` matches the Write tool and nothing else.
- `"Write|Edit"` uses the pipe syntax to match either tool.
- `"*"` or an empty string matches all tools.

Here is a PreToolUse hook limited to the Write tool:

```json
{
  "hooks": {
    "PreToolUse": [
      {
        "matcher": "Write",
        "hooks": [
          {
            "type": "command",
            "command": "your-command-here"
          }
        ]
      }
    ]
  }
}
```